**`max_workflow_runs_error`**

`max_workflow_runs_error` is the `error.type` of the `workflow_run.error` event that a client gets when a Claude Managed Agents session (beta) already has the maximum number of workflow runs open. A workflow run is the execution of an agent-written program that runs many agents. The maximum is 10 by default, and idle runs count toward it. At the limit the server refuses to start another run, and the agent's tool call gets an error. The limit covers only runs open at once; a session can start any number over its life.